A housing clinic student has a client interview this week and expects to need a common court document soon afterward. Two commands in the legal-clinic plugin from Anthropic's anthropics/claude-for-legal repository match those steps.

`/client-intake` is for the client interview. It produces a formatted case summary with the issues spotted, conflict flags and triage.

`/draft [doc type]` is for the point when she needs a first draft of a common document. It fills a practice-area template from the case notes. For an answer in an eviction case, she would run:

```
/draft eviction-answer
```

The plugin's `ramp` onboarding skill describes that result as a "starting point, not final". She still has to read the draft critically and decide what to change before showing it to her professor.